Writing onboarding notes for a ferry ticketing project, Ingrid wants to list by exact name the tools that the team's coding agent may call when it needs current Claude API facts. Her draft has one name and a question mark.

The recommended way for an agent to read live Claude Platform documentation is the Claude Platform docs MCP server, a server that adds tools to the agent's session. It has four of them:

- `search_docs`
- `get_doc`
- `get_navigation`
- `get_api_endpoint`

When `search_docs` and `get_doc` are available in a session, the agent uses them. Ingrid's notes also need a check, since another server may offer its own `search_docs`: a tool is part of this set only if its server's name contains `claude-platform`. Should the tools be missing or a call fail, the agent falls back to a web fetch tool or `curl`.